To see at a glance what Claude has been asked to do on a recurring basis, a team using Anthropic's oncall-kit reads a canvas or pinned note titled "Standing work in this channel". For each routine it shows the name, schedule, a one-line purpose, whether it is live or in shadow, and the date it last changed. Claude is asked to refresh it each time a routine is created, edited, promoted from shadow or disabled. A single pasted instruction sets this up: routine 4, the routine registry.